**Q: I keep seeing links like claude.ai/u/something. What are those, and what is the name at the end?**

Those links point to Claude profiles, and the last part is the person's Claude username. A username is your unique public @name on Claude, so no two accounts hold the same one. It also forms part of the link to your profile, in the form claude.ai/u/your-username. The profile is a page where you can share artifacts you've made in Claude. Profiles and usernames are in beta on Ultra plans, and profiles aren't available in Claude Mobile. A profile starts private unless its owner chooses to make it public.